Checking the new `diagnose_device` tool needs no model call in the support-desk example of anthropics/single-agent-loop-kit. When variant v1 of the "as-tool" example run made the `diagnostics` subagent callable through that tool, it also added tests for three paths: the happy path and the two failure paths. All three run with no model involved, and they are found in `tests/test_diagnose_device.py`.